Claude Fable is split across Amazon Bedrock's two endpoints. On `bedrock-mantle`, which hosts the Messages API at `/anthropic/v1/messages`, the available versions are Claude Fable 5.1 (`anthropic.claude-fable-5-1`) and Claude Fable 5 (`anthropic.claude-fable-5`), and both have open access for all Amazon Bedrock customers. Claude Fable 5.2 is absent from `bedrock-mantle`. Amazon Bedrock serves that version only on `bedrock-runtime`, the endpoint of the `InvokeModel` and `Converse` APIs.